**Bank reconciliation: already handled by Qonto's AI agents?**

Not as of Anthropic's case study on Qonto, which placed banking reconciliation next on the roadmap rather than among the agents' released capabilities. The case study calls it one of Qonto customers' most painful tasks. What Qonto's in-app agents, running on Claude, did at that point was split between two roles. The operator agent took high-frequency work such as preparing payroll as a bulk transfer and drafting client invoices, and the analyst agent answered questions about past and present transactions. Reconciliation was the planned next addition to that work.